**Can someone give me the exact model IDs covered by Claude's troubleshooting guidance for refusals and fallback? I thought it was an Opus-only thing.**

It spans five model families, not just Opus. Twelve models are listed as supported:

| Family | Model IDs |
|---|---|
| Fable | `claude-fable-5-2`, `claude-fable-5-1`, `claude-fable-5` |
| Mythos | `claude-mythos-5-2`, `claude-mythos-5-1`, `claude-mythos-5` |
| Opus | `claude-opus-5-6`, `claude-opus-5-5`, `claude-opus-5` |
| Sonnet | `claude-sonnet-5-6`, `claude-sonnet-5-5` |
| Haiku | `claude-haiku-5-5` |

Fable, Mythos, and Opus have three entries each, Sonnet has two, and Haiku has one. The guidance deals with empty responses, repeated refusals, and refusals that no fallback retried on another model.